# Forum thread: four quick doubts about Claude structured outputs

**Post.** I'm about to classify product feedback in Python with structured outputs, where Claude's reply follows a JSON schema I send. Does the feedback text need a special field? We're on AWS, so is the feature stable there? Can I try a Fable or Mythos model? We also set `strict: true` on our tools, and I'm curious whether that is handled differently for retention.

**Accepted reply.** The text needs no special field. It travels in an ordinary user message, and the schema in `output_format` controls what the answer looks like:

```python
from pydantic import BaseModel

client = Anthropic()


class Classification(BaseModel):
    category: str
    confidence: float
    tags: list[str]
    sentiment: str


feedback_text = "Great product, but the delivery was slow."
response = client.messages.parse(
    model="claude-opus-5-6",
    max_tokens=1024,
    output_format=Classification,
    messages=[{"role": "user", "content": f"Classify this feedback: {feedback_text}"}],
)
```

On AWS, all three platforms have the feature as stable: Claude Platform on AWS, Amazon Bedrock and Amazon Bedrock (bedrock-runtime).

Both model families support structured outputs. For Fable, the IDs are `claude-fable-5-2`, `claude-fable-5-1` and `claude-fable-5`. For Mythos, they are `claude-mythos-5-2`, `claude-mythos-5-1`, `claude-mythos-5` and `claude-mythos-preview`.

Your tool setting is called strict tool use, and it goes through the grammar pipeline that structured outputs use. It therefore has the same "qualified" eligibility for zero data retention (ZDR). Your prompts and Claude's outputs aren't stored, and the JSON schema alone is cached for up to 24 hours since it was last used. Note that restrictions apply to Covered Models.